**When a setting cannot be read**

Evaluating a security control can depend on its own setting and on a different setting that determines whether the control applies. If either one is unreadable, the Claude Compliance API security posture endpoint (`GET /v1/compliance/organizations/{organization_id}/security_posture`) reports the control with the `status` `not_evaluated`. This differs from `not_applicable`, which states that the control does not apply to the organization, and from `failed`, which concerns a value or an attestation.